**`delete:compliance_user_data` versus `read:compliance_user_data`**

`delete:compliance_user_data` authorizes all four content delete endpoints of the Claude Enterprise Compliance API: Delete chat, Delete file, Delete project document, and Delete project. It is distinct from `read:compliance_user_data`, which covers retrieval, and the two are granted separately when the Compliance Access Key is created. Both scopes exist only on Compliance Access Keys (`sk-ant-api01-...`) created in claude.ai. Admin API keys (`sk-ant-admin01-...`) can't use the chat, file, project, and attachment endpoints and receive 403 Forbidden.